**Decision guide: which GitHub identity for a cloud-provider Claude Code workflow?**

When the Claude Code GitHub Action runs through Amazon Bedrock, Google Cloud's Agent Platform, or Microsoft Foundry, you choose the GitHub identity that pushes its commits and posts its comments. Anthropic's example workflows for these providers use a custom GitHub App, so the other two choices are edits to that starting point.

**Custom GitHub App.** Choose this when you want only the three permissions the action uses: read and write on Contents, Issues, and Pull requests. Store the app's ID in the `APP_ID` repository secret and the contents of its `.pem` private key file in `APP_PRIVATE_KEY`. The workflow turns them into a token:

```yaml
- name: Generate GitHub App token
  id: app-token
  uses: actions/create-github-app-token@v2
  with:
    app-id: ${{ secrets.APP_ID }}
    private-key: ${{ secrets.APP_PRIVATE_KEY }}
```

The `anthropics/claude-code-action@v1` step then sets `github_token: ${{ steps.app-token.outputs.token }}`.

**Official Claude GitHub App.** Install it on the repository, then remove both the "Generate GitHub App token" step and the `github_token` line.

**GitHub's automatic token.** There is no app to create or install, but GitHub doesn't trigger your CI workflows on commits made with this token. Remove the token-generation step and keep the line in this form:

```yaml
github_token: ${{ secrets.GITHUB_TOKEN }}
```

Public repositories need one more decision. The Claude Code GitHub Action checks whether a commenter has write access, but the workflow's credential steps run first. In the example workflows, an unauthorized commenter is turned away only after an App token has been generated and the cloud sign-in has finished. Such a run leaves audit-log entries and uses Actions minutes. Placing a step that verifies the commenter's write access ahead of the credential steps prevents it.